An organization's Access Transparency transparency log (beta, served by Anthropic's Compliance API) is the append-only, signed record of its Access Transparency events. The log does not exist at the moment Access Transparency is enabled. It is created when the first Access Transparency event is recorded for the organization after enablement. Before that first event, every transparency log endpoint returns `404`.